**Two results side by side: reporting paid latency levers on the Claude API**

Some ways of shortening the wait on a Claude API workload cost extra money; fast mode, which gives faster output at higher cost, is one. Once such a paid lever has been measured, the report opens with a pair of results.

The first is the best configuration costing no more than the workload costs today. It shows how far the changes go with no money added. The second is the best configuration inside the user's cost limit. Whatever separates the two is what the additional dollars purchase. A single configuration can fill both roles, and the report then says so.

Each result is described by the same items: seconds, quality, cost per task and the number of runs behind it. When a target was set, the report also says whether each result meets it.

Under each result comes the contribution of every change that was kept. This can be expressed in one of two ways, depending on how the work was done. Where each change was measured alone, its contribution is its own measured ratio, labeled as measured alone. After a search over configurations, the contribution is how the result moves when only that change is removed.

The label matters because latency changes don't add up in a simple way. For that reason, candidates are first tested one at a time against the current setup, and those that helped are then tested as a group. No billed run is made merely to fill in the report.